**Trying something that isn't standard API yet**

A developer curious about having a fast executor model ask a stronger model for a plan is looking at a capability still in beta: the advisor tool. Claude Platform lets developers reach experimental features and new model capabilities before they become standard, and the mechanism is called a beta header. For advisor requests, the Messages API is paired with the header `advisor-tool-2026-03-01`.